**Q: My private package feed tokens sit in config files. Which of them can a sandboxed command see under srt on Windows, and can I hide one?**

The profile read grant in the Anthropic Sandbox Runtime's Windows alpha deliberately leaves these readable, so that a private feed's sign-in works inside the sandbox:

- npm: `.npmrc`
- pip: `pip.ini`, `pip.conf`
- NuGet: `%APPDATA%\NuGet\NuGet.Config`
- Maven: `.m2\settings.xml`
- Gradle: `.gradle\gradle.properties`
- git: `.gitconfig`, `.config\git\config`

A sandboxed command can read any token stored in them. To keep one unreadable for your own sessions, list it in `credentials.files` or `filesystem.denyRead`. To keep it unreadable for every session, exclude it from the grant.